**Is there a way to look for hourly jobs from inside Claude, without opening a job site in another tab?**

Yes. The Claude marketplace has a listing for Snagajob, found at claude.com/marketplace/plugins/snagajob under the tagline "Find your next job." It is a plugin, meaning an add-on that brings an outside service into a Claude conversation. Its purpose is to let you find hourly jobs on Snagajob without leaving the chat. To set it up, open the Snagajob listing and use the "Add to Claude" button, which opens in a new tab. Once Snagajob is part of the conversation, the job hunting itself happens in your chat with Claude.